**Release checklist: two tests for a Python agent that uses Claude's parallel tool calls**

Run these tests before shipping a loop built on the Claude Messages API and the Python SDK. They cover parallel tool use, in which one assistant turn contains several `tool_use` blocks.

**Test 1: inspect the shape of the history.** Find an assistant turn with two calls, `{"role": "assistant", "content": [tool_use_1, tool_use_2]}`, and read what follows it.

- Pass: one message, `{"role": "user", "content": [tool_result_1, tool_result_2]}`.
- Fail: `{"role": "user", "content": [tool_result_1]}` followed by `{"role": "user", "content": [tool_result_2]}`.

Agents that use async tools, the optional feature for slow custom tools, need a narrower version of this test. Check only that the first `tool_result` block of every call shares the one user message. Further blocks from a running call belong in later messages and should not fail the test.

**Test 2: compute tool calls per message.** Fill `messages` with the Message objects returned by `client.messages.create` during a run that includes independent operations:

```python
tool_call_messages = [
    msg for msg in messages if any(block.type == "tool_use" for block in msg.content)
]
total_tool_calls = sum(
    len([block for block in msg.content if block.type == "tool_use"])
    for msg in tool_call_messages
)
avg_tools_per_message = (
    total_tool_calls / len(tool_call_messages) if tool_call_messages else 0.0
)
assert avg_tools_per_message > 1.0
```

Text-only replies are left out of the denominator, and the `else 0.0` branch avoids dividing by zero when no tool was called. Nine calls over six tool-calling messages give 1.5, which passes. An average of exactly 1.0 means that no message held more than one call.